Two problems make older integration styles costly to maintain. Direct, point-to-point links between systems pile up over time until they form a complex web of dependencies, and integrations built on file transfer protocols have trouble meeting real-time requirements. This is the assessment given in Anthropic's Code Modernization Playbook, which describes the resulting maintenance burdens as significant and uses them to introduce integration modernization, one of four use cases it presents for agentic coding tools such as Claude Code.